**Decision guide: which PubMatic account type covers a task in Claude**

The PubMatic MCP connector for Claude ties its tools to the user's PubMatic account type, and it displays only those that the authenticated account is entitled to. The first step in planning a task is therefore to check which account type the task belongs to.

**The task concerns publisher performance, deals, sites, or ad tags.** These are Publisher capabilities. Reporting and insights covers publisher performance and deal troubleshooting. The area named deal and PMP operations handles creating a deal, updating it, pausing it, and resuming it. Inventory setup means creating sites and ad tags.

**The task concerns media buys, brand lift studies, or advertiser fees.** This work is assigned to Buyer or Activate Advertiser accounts. Such an account can create, update, and monitor Activate media buys and can set up brand lift studies, both under campaign and media-buy management. Advertiser fee transparency is a separate capability for the same accounts.

**The task is DSP onboarding.** The connector offers this to Demand Partner accounts, which use it to submit DSP details and go-live configuration.

**An expected tool does not appear in Claude.** Compare the task with the type of account that was authenticated. Someone signed in with a Demand Partner account who wants to pause a deal, for example, is asking for a capability that PubMatic's listing marks for Publisher accounts.